**How `between_tools` becomes `disabled` on a fallback model**

A request with thinking type `between_tools` may fall back to a substitute model that lacks this type. In that case the server-side attempt switches to `disabled`, as long as the model supports it. Where the substitute does support the request's thinking type, the request's configuration carries over. Both outcomes apply in the Claude Messages API under the `server-side-fallback-2026-07-01` beta header, when a `fallbacks` entry omits its own `thinking` field, as this one does:

```json
{"fallbacks": [{"model": "<substitute model>", "max_tokens": 2048}]}
```